A business school lecturer is preparing a class on how quickly AI software products can find an audience. He wants one example with a user count, a time frame and a clear account of which model sits behind the product.

Anthropic's case study on Base44 supplies all three. Base44 is a platform that turns plain-language descriptions into working applications for people who don't code. According to the case study, it grew to more than 2 million users globally in under six months. The case study ties that growth to a period in which Claude served as Base44's "creative center," its term for Claude's role in planning and user interface work.

On his slide, the lecturer can write the figure as 2+ million users worldwide in less than six months and credit it to Anthropic's Base44 case study.